Where an agent runs determines how its memory resources are spelled in Terraform. With Anthropic's beta provider, a configuration for Claude Managed Agents on Amazon Bedrock (`platform = "bedrock"`) inserts `bedrock_` into the type name. A memory store becomes `anthropic_beta_bedrock_memory_store`, a memory becomes `anthropic_beta_bedrock_memory`, and the agent itself is `anthropic_beta_bedrock_agent`. Such a configuration must stick to the Bedrock types. The general Managed Agents names lack that segment: `anthropic_beta_memory_store`, `anthropic_beta_memory` and `anthropic_beta_agent`.